After a member approves the login screen on a book-club website, the developer's server receives a credential that lasts an hour. The developer stores it and tries to pull the member's name out of it, without success.

With signing in with Claude, a Beta Service, that credential is the `access_token`, and sign-in doesn't use it. The person's details travel in the ID token, a signed JWT returned as `id_token` when the scope includes `openid`, so the name lookup belongs there.

The token response describes the access token and the grant with four fields:

- `access_token` expires after 1 hour.
- `token_type` is `Bearer`.
- `expires_in` is `3600`.
- `scope` lists the scopes that were granted.

To get the member's name, the site requests `openid profile`, validates the ID token, and reads its claims.